Priya runs the infrastructure for a logistics startup. One morning she suspects that jobs are piling up in one of her team's setups on the Claude API, and she wants summary numbers instead of reading through items one by one.

The Claude API beta reference has an endpoint for this, called Get Queue Statistics. It returns statistics about the work queue for an environment, the configured resource that her team created through `/v1/environments`. She sends a `GET` request and replaces `{environment_id}` with her environment's ID:

```
GET /v1/environments/{environment_id}/work/stats
```

The request suits her question because it describes the queue itself. If Priya later wants the individual entries, she uses List Work Items at `GET /v1/environments/{environment_id}/work`, and Get Work Item at `GET /v1/environments/{environment_id}/work/{work_id}` gives detailed information about a specific one.